**Worked example: tallying what a Claude Enterprise custom role grants**

An administrator of a Claude Enterprise organization wants to know what one custom role allows. The Admin API endpoint is `GET /v1/organizations/rbac_roles/{rbac_role_id}/permissions`, called here with the Python SDK:

```python
client = anthropic.Anthropic()

permissions = client.beta.organization.rbac_roles.permissions.list(
    "rbac_role_01CdEfGhIjKlMnOpQrStUv", limit=20
)

for permission in permissions:
    print(permission.action)
```

The response contains two rows:

```json
{
  "data": [
    {
      "type": "rbac_role_permission",
      "resource": {
        "type": "organization",
        "organization_id": "12345678-1234-5678-1234-567812345678"
      },
      "action": "capability_access_all_ga"
    },
    {
      "type": "rbac_role_permission",
      "resource": {
        "type": "connector_tool",
        "connector_id": "mcpsrv_01WxYzAbCdEfGhIjKlMnOp",
        "tool_name": "search_tickets"
      },
      "action": "use"
    }
  ],
  "has_more": false,
  "next_page": null
}
```

Every row joins a `resource`, the thing it applies to, with an `action`, what is granted on it. A resource can be the organization's product features, a connector tool, a connector OAuth scope, a single connector, or all connectors.

The second row is narrow: the role may `use` the `search_tickets` tool of one connector.

The first row is a blanket grant. On an `organization` resource, `capability_access_all_ga` stands for every stable product feature, meaning each feature without a beta or research preview label. The API does not expand it into one row per feature, so the tally must count all of those features even though none is named. The wider variant, `capability_access_all`, would cover every product feature.

Three things stay out of the tally under either variant: model access, the admin-panel permissions whose names begin with `permission_`, and `inference_hooks_inspection`. No row here names `inference_hooks_inspection`, so these rows do not give it to the role.